A browser automation that breaks partway through a DocuSign flow without a clear error may have skipped the login check. The explanation is that a session which isn't authenticated gets redirected with no notice, so the automation goes on clicking for interface elements that are not there. This account of DocuSign's behavior comes from gotchas.md, a reference file of the job-post-builder skill in Anthropic's small-business plugin, where it justifies having Claude confirm the login state first.